**The policy-redraft skill and its place in the Regulatory Counsel plugin**

The regulatory-legal plugin, also called the Regulatory Counsel plugin, is published in Anthropic's GitHub repository anthropics/claude-for-legal. It watches regulatory feeds, diffs new regulations against a policy library and surfaces gaps, meaning the places where a policy needs to change in light of a rule. The work of addressing a gap is divided into stages. Gap-surfacer finds the gap, policy-diff names what needs to change, and the `/policy-redraft` skill takes the next step by producing a marked-up redraft of the affected policy section. That redraft is meant to be small, specific and flagged, and it goes to the policy owner for review.

The gap being closed comes from `/regulatory-legal:gaps` or `/regulatory-legal:policy-diff`. What comes out is a first draft for internal review, and it is not intended for direct application to approved policy documents.

Two rules shape that draft. The first concerns its size. The skill asks Claude for the smallest possible edit: strike a word before a sentence, a sentence before a paragraph, and a paragraph before a section. Only the sections that the gap affects are touched, the policy is not restyled, and every change comes with an inline comment explaining why it was made.

The second rule concerns location. The result is a Policy Redraft Memo, written to a new file or into the matter workspace (the folder for a particular matter):

```
[policy-name]-proposed-redraft-[YYYY-MM-DD].md
```

Because the memo is a proposal and not an edit, the skill forbids Claude from writing directly to the policy document itself, such as `[policy-name].md`.